The Claude for Manufacturing plugin from Anthropic has a rule its README calls "No invented numbers." The rule covers two cases. If a skill cannot read a figure, it reports that figure as unreadable and never guesses a value. If a result comes back empty, the skill reports it as empty and never writes it down as zero.